A board-game convention assigns hundreds of attendees to tables, and its seating service must receive a result that code can parse directly. The developer fears that forcing a rigid shape on Claude Opus 5.5 leaves it no room to weigh conflicting preferences, so she planned two calls: one to reason in prose and one to convert the prose.

One Claude API request is enough. `output_config.format` works together with thinking. The text block of the response holds only the JSON, and thinking is where Claude works out the answer. Claude Opus 5.5 uses adaptive thinking, in which Claude determines whether and how much to think, even when the `thinking` field is left out. She sets `output_config.format`, parses the text block, and sizes `max_tokens` for both parts, since thinking and text share that limit.